**Reference: the 24 tools of the Tally plugin for Claude**

The Tally plugin, a form-creation plugin in the Claude marketplace, lists 24 tools. Its listing gives them alphabetically, from `apply_logic` to `update_settings`, with names only. The table below sorts them into groups by the words in each name; the groups are a reading aid, not categories from the listing.

| Group | Count | Tools |
|---|---|---|
| Forms and workspaces | 7 | `create_new_form`, `load_form`, `list_forms`, `list_workspaces`, `publish_form`, `set_form_title`, `update_settings` |
| Blocks | 5 | `create_blocks`, `configure_blocks`, `list_blocks`, `move_blocks`, `remove_blocks` |
| Pages and questions | 4 | `remove_pages`, `reposition_pages`, `remove_questions`, `reposition_questions` |
| Logic, layout and styling | 5 | `apply_logic`, `set_column_layout`, `extract_brand`, `inspect_custom_css`, `update_custom_css` |
| Results and documentation | 3 | `fetch_submissions`, `fetch_insights`, `search_documentation` |

Several patterns help in remembering the set. Pages and questions each get the same pair of verbs, remove and reposition, while blocks get five: create, configure, list, move and remove. Custom CSS appears twice, once to inspect and once to update. Two tools begin with `fetch_`, one for submissions and one for insights, and three begin with `list_`, for blocks, forms and workspaces. Only one tool, `search_documentation`, has a name that refers to documentation.